**Long inputs with consistent model behavior**

Long-context work depends on the model continuing to follow instructions, call tools, and reason as the context fills up. Claude Opus 5 keeps all three consistent across its whole context window. The size of that window is 1M tokens. There is no gap between the standard size and the upper limit on Claude Opus 5, because 1M tokens is the default as well as the maximum.